A trial protocol needs a place to record what will be done to watch participant safety and to learn how safe the study intervention (the drug, biologic or device) is. Procedures carried out for screening, eligibility or enrollment need a home as well. In the FDA clinical protocol template that ships with the clinical-trial-protocol skill in the anthropics/healthcare repository on GitHub, all of these are listed and described in Section 8.2, titled "Safety and Other Assessments." That template targets Phase 2 and 3 trials under an Investigational New Drug (IND) or Investigational Device Exemption (IDE) application.